# Line-by-line commentary: asking a self-hosted Managed Agents session a follow-up in Python

This Python SDK program talks to a session on a self-hosted Claude Managed Agents server. The session already exists. Its first message could have traveled in the `initial_events` parameter of `client.beta.sessions.create`, which creates the session and delivers the message in one request, so that the agent begins at once. Later messages use a different call. Run the program when the session is idle.

```python
import os
from anthropic import Anthropic

client = Anthropic()
session_id = os.environ["SESSION_ID"]

with client.beta.sessions.events.stream(session_id) as stream:   # A
    client.beta.sessions.events.send(                            # B
        session_id,
        events=[{"type": "user.message",
                 "content": [{"type": "text", "text": "Which file is largest?"}]}],
    )
    for event in stream:
        match event.type:
            case "agent.message":                                # C
                for block in event.content:
                    if block.type == "text":
                        print(block.text, end="")
            case "session.error":                                # D
                print(event.error.message if event.error else "unknown")
            case "session.status_idle":                          # E
                if event.stop_reason.type != "requires_action":
                    break
            case "session.status_terminated":                    # F
                break
```

**A and B.** The send sits inside the `with` block on purpose. A stream carries only what happens after it opens, so it has to be open before the message goes out. The `user.message` object has the same shape as an entry in `initial_events`.

**C.** Reply text comes in `agent.message` events. Each has a `content` list, and the type check limits printing to text blocks.

**D.** No `break` follows the print. The server can retry a model call that failed and still complete the turn.

**E.** An idle status normally means that the turn is over. The exception is the stop reason `requires_action`, which marks a pause for a tool call, so reading continues.

**F.** Termination ends the loop without conditions.